**Elements in a Claude Code mod, with the Button as a case study**

A mod is a Claude Code plugin whose hooks module registers handlers for events. One of those events is `ui.render`, and a hook on it returns a tree that an app draws at a render site, which is an extension point in Claude Code's interface such as `Pane` or `AbovePrompt`. The pieces of that tree are called elements. `Box`, `Text`, `Button`, `Code`, `Input`, `Select`, and `Svg` are all elements, and each one takes props.

One tree can be drawn by more than one app, and the apps do not always agree on what appears. The `Button` shows this clearly. Given a `children` prop, the Desktop app puts the children on the button. The VS Code extension shows the button's `label` prop where the children would have gone. A mod author who sets both props has therefore written two visible texts, one for each app.

`label` has a second job. Screen readers in the Desktop app and in the VS Code extension both announce the button by `label`, whatever is on screen. The prop should hold text that works as the button's name. When a mod leaves it unset, `label` defaults to the text found inside the children.

The form of the children affects which Claude Code version the mod needs. Once a `Button` has children that are anything other than a single string, it requires Claude Code v2.1.295 or later.